**Q: In Python I passed only `user_profile_id` as the extra field on `bedrock-runtime`. Will the same one-field trick work in our TypeScript and C# ports? All are on earlier SDK versions.**

No, those two behave differently. On an earlier SDK for Claude on Amazon Bedrock (`bedrock-runtime`), TypeScript uses `body` and C# uses `MessageCreateParams.FromRawUnchecked()`. In both, the option replaces the whole request body instead of adding to it.

Supply every field of the request along with `user_profile_id`, including `model`, `max_tokens` and `messages`. Keep `model` unchanged, and keep `stream: true` if you stream, because the SDK builds the URL from those values.

The ID attributes the request to an end customer. Omit it for Claude Opus 4.1, where it can trigger a `400`, and for batch inference jobs.